A freelance developer named Tomasz is writing a Claude Code slash command that asks the user a couple of questions and then saves the answers to a file. He is unsure what belongs at the top of the command file and which tools it has to list.

The plugin-dev toolkit in Anthropic's claude-plugins-official repository includes an example, `create-settings-command.md`, that does this same job. Its frontmatter, the YAML block between the `---` lines, has two fields:

```markdown
---
description: "Create plugin settings file with user preferences"
allowed-tools: ["Write", "AskUserQuestion"]
---
```

The two listed tools match the two things the command does. AskUserQuestion gathers the user's preferences, and Write creates the `.claude/my-plugin.local.md` settings file.